Four tools whose names share the prefix `ZohoMCP_` appear together in one Claude marketplace listing: `ZohoMCP_listTools`, `ZohoMCP_getSchema`, `ZohoMCP_getFeatures` and `ZohoMCP_executeTool`. They make up the tool set of a connector that lets AI assistants access and manage billing and subscription data using natural language. That connector is the Zoho Billing MCP connector, listed under the title Zoho Billing.